The foreword of Anthropic's Enterprise AI Transformation Guide, headed "The AI imperative: why the time to act is now," opens with two figures about generative AI (GenAI). It cites that 92% of companies plan to invest in GenAI over the next 3 years, while only 1 percent believe their investments have reached full maturity. From there the guide argues that investment alone won't get a company to that point.